**Code and the code's first tool request in one message**

A single Claude API response can contain both the Python that Claude wrote and a tool request issued by that Python. This happened in the opening response of the Claude Cookbook's Python example published November 24, 2025, run on `claude-sonnet-4-6`. After a text block came the code, inside a server tool use block whose ID began with `srvtoolu_` and whose caller was `direct`. The third and last block, with an ID beginning `toolu_`, requested the employee lookup tool `get_team_members` from the code execution environment, and the `stop_reason` was `tool_use`. The feature at work was programmatic tool calling (PTC), beta `advanced-tool-use-2025-11-20`.